Moving to a deployment of an earlier model version is the remedy for one API rejection in the Claude Code CLI on Microsoft Foundry. The new deployment name goes in the same place where the model was originally set or pinned, for instance the `ANTHROPIC_DEFAULT_OPUS_MODEL` variable if an Opus model was pinned there. The rejection that calls for this change reads `The requested model is not available from any serving location permitted for this request`.